Ngozi tests releases for a language-school app whose video classes have a custom-built meeting screen. The developers just moved to a newer version of the meeting library, several things that worked last month are broken, and she has one afternoon to decide where to look.

The library is the Zoom Meeting SDK for iOS. Under "Upgrade regressions," the "iOS Common Issues" guide in the Zoom plugin, part of Anthropic's `knowledge-work-plugins` repository, gives two steps. The first is to compare protocol and category signatures against the prior version. The second is to re-test custom UI extensions first, because, in the guide's words, "they are usually most drift-prone."

Ngozi asks a developer to put the old and new signatures side by side and note the differences. She starts her own testing with the custom meeting screen and leaves the rest of the app for afterward.